A 3.5 average on a survey question is ambiguous: respondents might all be lukewarm, or half might love the thing while half hate it. Likewise, answers piled up at 1 and 5 (a bimodal distribution) say something different from answers piled up at 3 (a normal distribution). These examples support the advice to look at the distribution of responses and not only averages, given in Anthropic's synthesize-research skill, part of the product-management plugin in the anthropics/knowledge-work-plugins GitHub repository.